**`ANTHROPIC_DEFAULT_*_MODEL` variables for pinning models**

`ANTHROPIC_DEFAULT_OPUS_MODEL`, `ANTHROPIC_DEFAULT_SONNET_MODEL`, `ANTHROPIC_DEFAULT_FABLE_MODEL` and `ANTHROPIC_DEFAULT_HAIKU_MODEL` pin the model IDs that Claude Code uses. In a team deployment on Claude Models on Google Cloud (Anthropic managed), pinning keeps a Claude Code update from moving everyone to a newer model at once. Add them to the settings `env` block that already holds the three provider variables, replacing these examples with the Claude API model IDs you want:

```json
{
  "env": {
    "ANTHROPIC_DEFAULT_OPUS_MODEL": "claude-opus-5-5",
    "ANTHROPIC_DEFAULT_SONNET_MODEL": "claude-sonnet-5-5",
    "ANTHROPIC_DEFAULT_FABLE_MODEL": "claude-fable-5-1",
    "ANTHROPIC_DEFAULT_HAIKU_MODEL": "claude-haiku-4-5-20251001"
  }
}
```